**I updated my MCP client to 2026-07-28, and it now rejects replies from older servers because `resultType` is missing. The field is mandatory, so rejecting is correct, yes?**

No, that is a bug in the client. Model Context Protocol (MCP) specification 2026-07-28 does require `resultType`, the string that identifies the type of a `result` object. However, servers that implement earlier protocol versions don't include the field. For backward compatibility, clients MUST treat an absent `resultType` as `"complete"`, which means the request succeeded and the result holds the final content.

```typescript
const resultType = "resultType" in result ? result.resultType : "complete";
```

The default covers only a missing field. A `resultType` that is present with a value your client doesn't recognize MUST be considered invalid.